**Writing a runbook for our self-hosted Claude Managed Agents server. Can someone list the timeouts under `limits` and say what each one guards?**

There are four, and they cover three kinds of traffic:

| Setting | Default | What it governs |
| --- | --- | --- |
| `limits.model_call_timeout` | `20m` | One model call, retries included |
| `limits.stream_idle_timeout` | `5m` | One attempt whose model response delivers nothing |
| `limits.mcp_call_timeout` | `4m` | One MCP tool call |
| `limits.event_stream_idle_timeout` | `10m` | A client's event stream that receives no event |

The first two concern the server's calls to the model, the third concerns MCP tools, and the fourth concerns streams that clients have open. All four go in the server's YAML settings file: `compose.config.yaml` on Docker Compose, or the `server.config` value of the server Helm chart on Kubernetes. Restart the servers after you edit it.